Protecting employees and assets is the purpose that Anthropic's case study attaches to a 10-20% improvement in safety audit accuracy, linking the gain to the customer's core value of safety. The customer's own explanation for the improvement was the focus on details shown by its AI agents, which run on Claude through Google Cloud. That explanation came from Dr. Marwan Sherri, a Data Scientist at AES.